Shift schedules for a restaurant chain come from a planner built on Claude Sonnet 4.6. Its developer switched to `claude-sonnet-5-6`, saw every request succeed, and wondered whether anything had changed underneath. The requests have never specified how hard the model should work.

One setting did change: the default effort level. A request that sets no effort level runs at `medium` on Claude Sonnet 5.6. On Claude Sonnet 4.6, Sonnet 5 and Sonnet 5.5, the same request ran at `high`. No error marks the drop, so the planner has been running one level lower since the switch.

There are two ways forward. Set the effort level to `high` explicitly to stay where the planner was, or test several levels on real scheduling requests and set the one that suits the product.